**Q: I don't want Claude searching the web or pulling from my integrations. I just want it to think harder about my question. What do I use?**

Use extended thinking on its own. Among Claude's three capabilities for finding information and solving problems (web search, extended thinking, and research), extended thinking alone is the best choice when you don't want to search the web or use integrations and simply want Claude to think harder about your query to figure out the answer.

The other two don't match your request. Web search runs searches on the web, and research synthesizes information from the web and your integrations. Extended thinking lets Claude explore multiple angles on the problem before concluding.